Someone looking for an official mentor-matching scheme in the Model Context Protocol (MCP) project will not find one in v0.1 of the Governance Working Group's charter, which promotes mentorship culturally and rules out a formal pairings program for that version. Helping contributors advance is still covered: practice for movement between contributor ladder tiers is stewarded in coordination with SEP-2148. Both duties form the Contribution Culture & Mentorship scope of the Governance Working Group.